**If Claude Sonnet 5.6 won't let me require a tool call, how do I still get well-formed calls to my order lookup tool?**

Since `tool_choice` types `any` and `tool` return a 400 on Claude Sonnet 5.6, combine four changes:

1. Send `tool_choice: {"type": "auto"}`.
2. State in the prompt when the tool should be used.
3. Turn on strict tool use by marking the tool `strict: true`, and put `additionalProperties: false` on every object in its schema. Strict tool use supports a subset of JSON Schema.
4. Update that strict tool's schema keywords and your response handling.

With `auto`, Claude Sonnet 5.6 can reply without calling the tool at all, so your code needs a path for that outcome.